`ANTHROPIC_API_KEY` and `ANTHROPIC_AUTH_TOKEN` take precedence over a profile in the Anthropic Terraform provider on the Claude API. If either variable is set, the provider uses it and gives no warning. The exception is a provider block that sets `profile`. To use a federation profile in a pipeline, or an `ant auth login` profile at a terminal, remove these variables from the job or shell.